# How to request an investigation summary with employment-legal

These steps cover the `investigation-summary` skill of the Employment Counsel plugin (`employment-legal`) in Anthropic's claude-for-legal repository on GitHub. The skill turns a privileged investigation memo into a summary for one chosen audience.

**1. Pick the matter and the audience.** The command takes two arguments in order: the matter name, then the audience. Three audience values are accepted: `hr`, `leadership` and `outside-counsel`.

**2. Run the command.** Put the matter's name in place of the bracketed placeholder and end with the audience. For a leadership version, the form is:

```
/employment-legal:investigation-summary [matter name] leadership
```

**3. Expect a reference skill to load.** The skill's first instruction to Claude is to load `internal-investigation`, a reference skill, and run Mode 5 (Audience summary). That load is meant to happen before any substantive work, because the detailed audience-stripping rules and the summary templates are kept in `internal-investigation`.

**4. Respond if the memo is missing.** A summary is drafted from the investigation memo. When the matter has no memo yet, the skill directs Claude to offer to draft the memo first.

**5. Send the draft to a lawyer.** According to the plugin's README, every output is a draft for attorney review and not a legal conclusion, so a lawyer reviews and verifies the summary.